A passing result can sit alongside role policies that differ from the CloudFormation template, so engineers who create IAM roles with their own tooling need a manual review. This holds for Enterprise Frontier Safeguards (beta) customer-owned storage on Amazon S3. Go role by role, checking both the trust policy and the permissions against the template. Neither of them is read, for any role, by the Claude Console check named **Test setup**.